**Why won't `claude plugin disable` let me turn off a plugin?**

One reason is that another enabled plugin depends on it. Claude Code 2.1.143 (May 15, 2026) introduced plugin dependency enforcement, and with it `claude plugin disable` refused to act when some other enabled plugin depended on the target. The refusal came with a copy-pasteable disable-chain hint that you can use to proceed.

Enforcement also worked in the opposite direction. `claude plugin enable` force-enabled transitive dependencies, meaning the plugins that your target depends on and the ones those depend on in turn. Enabling a single plugin may therefore switch on several others.